**Two ways to deliver early output after a dropped response**

Partial logs arrive from an unfinished async job, but the conversation's last message is still the one announcing that the job started, because Claude's reply was discarded. The application can keep waiting and include the logs in the final result. It can also send the same request to the Claude API again, get a response from Claude, and then pass the logs as a late result. Editing them into the existing block is not advised, since that block is the call's first running result.